Microsoft Foundry offers Claude's MCP connector in beta through the Messages API, for all models. The connector lets a request reach remote Model Context Protocol (MCP) servers with no separate MCP client. The Messages API is the only API listed for the connector on Foundry. Managed Agents, which supports the feature on the Claude API, Claude Platform on AWS and Claude Models on Google Cloud (Anthropic managed), is not listed there.